**Subagents can shrink web access but not expand it**

A subagent in a Claude Managed Agents multiagent session has no way to give `web_search` or `web_fetch` more reach than the other applicable domain lists permit. It can only reduce that reach. Two combination rules produce this for agents in the `predefined_agents` list of `subagents`. A host must be covered by all of the permit lists that apply, which are the `allowed_domains` settings. Blocked hosts accumulate across agents, because the `blocked_domains` settings are summed. Managed Agents is currently in beta.